**Will Ctrl+C undo the delete?**

At a ski resort's software vendor, an engineer deleted the sandbox pod of a lift-scheduling agent on self-hosted Claude Managed Agents. `kubectl` printed `deleted` and then sat there. He hesitates to interrupt it in case that cancels the removal.

Pressing Ctrl+C is safe: it leaves the delete in effect. The pod's code can still be running, though, so he picks up the procedure for `Terminating` pods at its third step, ending the processes. The pod's name is `${POD:-$SANDBOX}`, from the variables he set for the delete:

```bash
kubectl -n cma exec ${POD:-$SANDBOX} -c worker -- \
  /bin/sh -c 'kill -KILL -1'
```

The remaining steps follow in order. He checks that the pod no longer shows `Terminating`, force-stops the session's work item, decides whether to power off the node, and revokes and replaces credentials.